A developer at a tutoring company has to schedule, reschedule and cancel Zoom lessons from the booking system, with a predictable result every time. An AI client is already connected to Zoom's hosted server, so he wonders whether to route these actions through it.

What he needs is deterministic meeting CRUD, which stands for create, read, update and delete. For such tasks, the zoom-mcp skill in the Zoom plugin for Claude (anthropics/knowledge-work-plugins) says to use the plugin's REST API skill instead of assuming those operations exist on the current Zoom MCP surface. That surface, which Zoom hosts over the Model Context Protocol, is centered on other work: semantic meeting search, meeting asset retrieval, recording resource retrieval and Zoom Docs creation from Markdown. He therefore turns to the REST API skill for the booking logic.